**terraform init looks for hashicorp/anthropic in my child module**

*My root configuration already declares the Anthropic Terraform provider, so I assumed child modules inherit it. Why does `terraform init` fail while searching for `hashicorp/anthropic`?*

Declaring the provider address in the root isn't enough. Each Terraform module that uses resources or data sources from the Anthropic provider must name the address in its own `required_providers` block, with this argument:

```hcl
source = "anthropics/anthropic"
```

When a module lacks that line, Terraform goes looking for `hashicorp/anthropic`, and `terraform init` fails. Go through every module that contains an Anthropic resource, such as `anthropic_workspace`, or an Anthropic data source, and add the line to that module's `required_providers` block. Note that the namespace is `anthropics`, with an s, while the provider name is `anthropic`.